**Q: I figured the hard part of an Agent SDK workshop breakout is choosing the perfect mix of tools and sub-agents. Should I budget most of the session for that?**

That would be the wrong split. According to Anthropic's Agent SDK workshop, component selection, meaning your choice of tool categories and sub-agents, usually stabilizes in the first 10 minutes of a breakout. Prompt tuning is where the real work is.

Both live in the same file, `config.py`, which holds the component picks and the system prompt. Once your picks have settled, spend the remaining time adjusting the prompt one change at a time, re-running with `./workshop breakout <name>`, and checking whether the result improved or got worse.